An assistant corporate secretary must organize the votes and resolutions an acquisition needs and finds that a note saying only "approval required" tells her little. The diligence-issue-extraction skill in Anthropic's claude-for-legal corporate-legal plugin treats shareholder votes and other corporate approvals as items to hand to the closing-checklist skill. Its list includes §280G cleansing votes, required stockholder consents, required board resolutions, appraisal-rights notice periods, conversion mechanics, and any other corporate approval the deal needs to close. For these, the skill tells Claude to characterize four things: the action, the approval threshold, the statutory or charter source, and the timing constraint. A handoff written that way tells the secretary what must happen, how much approval it takes, where the requirement comes from, and what timing applies.